Reading through a colleague's pull request to the Anthropic SDK for Rust, a reviewer finds two things that are not bugs. The change adds a public option that the description never mentions, and one function goes against a written rule of the project. He wonders whether either deserves more than a passing remark.

REVIEW.md, the review instructions in Anthropic's anthropic-sdk-rust repository, puts both in its "Important" category, which it reports as well as functional bugs. Any violation of the repository's `CLAUDE.md` file is Important, and the reviewer is told to quote the rule that was broken. A new public name, parameter or option that the PR description does not list is also Important. He therefore files two findings: one quoting the line from `CLAUDE.md`, and one naming the option missing from the description.